Three agent runs launched from one configuration will each write to a separate filesystem, and a file saved by one is absent from the others. If that configuration changes often, the team needs its own change log to know which settings a given run used. Both points follow from how Claude Managed Agents (beta) works: every session gets its own sandbox instance even when sessions reference the same environment, and environments are not versioned.